**Q: A coworker told me the word "claude" is completely banned from Claude Code plugin names. Mine is `mcp-for-claude`. Will validation error out?**

No, that name gets a warning rather than an error. `claude plugin validate` prints:

```
Plugin name "<name>" reads as one of Anthropic's own
```

The warning applies when `claude`, `anthropic`, or `anthropics` appears as a whole word somewhere the reserved-name error doesn't cover. In `mcp-for-claude` the word comes last, so it falls in this group.

Your coworker is thinking of the stricter cases, which are errors: names starting with `claude-`, `anthropic-`, `anthropics-`, or `cc-plugin-`; the exact names `claude`, `anthropic`, `anthropics`, `claude-code`, and `claude-mods`; and names that put `official` beside `claude` or `anthropic`.